`BetaRefusalFallbackMiddleware` is the Python SDK class for client-side fallback, a beta feature that retries a refused Claude Messages API request on the models you list. Every retry it makes is its own request, charged at the prices of the fallback model that receives it. The refused request can also be billed in some cases. With the client below, a retry that goes to Claude Opus 4.8 costs what Claude Opus 4.8 costs, whichever model you called first.

```python
from anthropic import Anthropic, BetaRefusalFallbackMiddleware

client = Anthropic(
    middleware=[BetaRefusalFallbackMiddleware([{"model": "claude-opus-4-8"}])],
)
```